`thinking.block_binding` is the Claude Messages API object that controls preserved-thinking enforcement, the check that a replayed `thinking` block matches the conversation before it. It depends on the `thinking-binding-controls-2026-08-01` beta header. Sent without that header, it currently produces a 400 whose message ends in `block_binding: Extra inputs are not permitted`. This error is no sign that the preserved-thinking check ran.